`--admin` and `--scope "org:admin"` both request the `org:admin` scope in `ant auth login`, the sign-in command of Claude's `ant` CLI, and they apply in order. Start with `--admin`, which adds `org:admin` to the scopes that a sign-in already requests. Should that fail with `This organization doesn't allow signing in without an API key`, rerun the admin sign-in commands with the other flag in its place. The token you get that way can manage your organization but can't call Claude.

```bash
ant auth login --profile admin --scope "org:admin"
```